A nightly GitHub Actions job that asks Claude to summarize test failures needs a credential for the Claude API. It can obtain one that is short-lived by starting from something GitHub already offers, a signed identity token for the workflow run. The workflow hands that token over, gets a short-lived Anthropic access token in return, and uses the access token on its API requests. Anthropic's name for this exchange is Workload Identity Federation (WIF).